**Stale search results in a research agent**

A research agent that calls web search dozens of times collects results that Claude has already read and used. Those older outputs keep occupying context without serving a purpose. The Claude API can drop such results when the conversation context grows past a configured threshold. This is especially useful for tool-heavy agentic work, whether the outputs are search hits or file contents. The context editing strategy that does it, available in beta with the `context-management-2025-06-27` header, is `clear_tool_uses_20250919`.